**400 error redeeming a fallback credit token after bad JSON: just retry?**

*Claude API, server-side fallback beta, with a schema. The output missed the schema, a refusal followed, and my retry with the token got a 400.*

This case applies when the requested or a fallback model is later than Claude 5.5. The fallback credit token, which a refusal can carry for your own retry, depends on what the mismatched output was. After a mismatched tool call, the refusal has no token. After mismatched JSON output, redeeming the token can return a 400 error.

Your next step turns on server tools. If none ran, send the request again without the token. If one did run, pass the error back to your caller, because retrying would execute the tool a second time and bill it again.